Hannah administers a Claude Enterprise organization and clicks through settings to adjust how Claude replies in each Slack channel. She wants a C# script to do it, to set instructions in one call and to report on adoption.

The Anthropic C# SDK covers this through its Claude Tag support, which arrived in stages:

- 13.3.0 (2026-10-23) added Claude Tag endpoints for Claude Enterprise organizations.
- 13.8.0 (2026-11-10) added `reply_mode` to Claude Tag Slack channel settings, and Claude Tag metrics to the analytics summaries and users reports.
- 13.9.0 (2026-11-16) added Update Bundle, which sets a Claude Tag Bundle's instructions, and began returning instructions on Bundle.

Hannah's script needs all three pieces, so 13.9.0 is its minimum version. It can set a Bundle's instructions with Update Bundle and read them back from the Bundle.